# Decision Guide: Getting a Document Out With RIA Sign

RIA Sign, a plugin for Claude that collects electronic signatures through WhatsApp, accepts several starting points. The right one depends on what you already have.

**You have a finished PDF.** The plugin can send it for signature to a single signer or to several. You can set a signing order, and you can add optional identity checks, which consist of a selfie and an ID photo.

**You have the wording of a contract.** Existing contract text can be sent for signature through the plugin.

**You have only an idea of the agreement.** Describe it in plain language, and RIA Sign can draft a contract from that description.

**You expect to use the same contract again.** Save it as a reusable template. A template contains placeholders, and each signer fills these in when signing.

Eight of the plugin's tools cover drafting, uploading and sending:

- Contracts: `analyze_contract`, `generate_contract`
- Uploads: `request_upload_url`, `upload_file`
- Sending: `send_document`, `send_contract_text`, `send_structured_contract`, `send_template`

Two points apply whichever path you choose. First, the plugin authenticates through OAuth, an authorization method, using your own RIA Sign account. Second, sending has an effect outside Claude: when a document is sent, real WhatsApp messages are dispatched to the signers. Check the document and the list of signers before you send.